**Adaptive and enabled thinking**

`{"type": "adaptive"}` and `{"type": "enabled"}` are two settings of the `thinking` parameter in the Claude beta Messages API. The adaptive setting leaves it to Claude to decide when to think and how much. The enabled setting, called manual extended thinking, has the developer set `budget_tokens`, which must be at least 1,024:

```json
"thinking": {"type": "enabled", "budget_tokens": 1024}
```

Thinking tokens count toward the request's `max_tokens` limit. Which `type` values are accepted depends on the model.